By default, the Claude API accepts a given GitHub Actions identity token just once, and that limit collides with how `terraform apply` works. The Anthropic Terraform provider connects once while planning and again while applying, so the second connection can't present the same identity token again. It needs a saved access token instead. Saving one is what a federation profile does, so GitHub Actions workflows should use a profile and not the federation environment variables.